Tidying the Claude inventory at a commercial printing company, a developer sees a press-calibration add-on whose author left in spring. A colleague suggests waiting, on the theory that it will vanish once the author's account is deleted.

Waiting is not dependable. Removing a member from a Claude Enterprise organization does not remove their plugins, which stay in the inventory under the member's `user_id`. They can remain after the account is deleted as well.

The Plugins API offers a direct route. Its `owner_user_id` filter still finds a departed member's plugins, so the developer can list them, read their details and download their files using an Enterprise Admin API key with `read:plugins`. Unwanted ones are removed with `DELETE /v1/organizations/plugins/{plugin_id}` and `write:plugins`. Deleting a member-owned plugin works only when its marketplace (the container it lives in) has the source `manual`, meaning uploaded rather than synchronized from Git.